The Anthropic C# SDK, distributed as the `Anthropic` NuGet package, is typed for convenient use of the documented Claude API. Classes such as `MessageCreateParams` for requests and `Message` for responses are examples of that typing. The SDK is not limited to the documented surface: it also supports working with parts of the API that are undocumented or not yet supported.